**Q: What comes with the Fysigo plugin?**

Two components appear under "What's included" on the Fysigo plugin's page in the Claude marketplace. One is the connector, named Fysigo, which connects to app.fysigo.com. The other is named fysigo-mcp. Its description carries the "18+ only" label and says it is for running a Fysigo coaching practice through the Fysigo MCP server.

The plugin as a whole is also restricted to users aged 18 and over, and it lets you run your Fysigo coaching practice from Claude.